**My background task in Claude Code was logging heavily and then just died. Is there an output cap?**

Yes, the cap is 5GB. A background task in Claude Code is a Bash command running asynchronously, with its output written to a file that Claude can read. Once that output exceeds 5GB, Claude Code terminates the task automatically. It doesn't do so silently: a note in stderr explains why the task was ended, so stderr is the place to confirm that output size was the cause. For a very verbose process, such as a server with detailed logging, keep the total output below 5GB if you need it to continue running.